# Troubleshooting: Claude Code behaves differently after signing in to an organization

When a developer signs in to an organization from Claude Code in the terminal, settings from the Enterprise Admin Console apply, including some fields saved for Claude Desktop under **Organization settings > Desktop 3P**. The developer's own settings files can't override them, so an admin has to check the console.

**A package install fails in Claude's shell.** Check **Allowed egress hosts** on the **Capabilities** page. A filled-in list sandboxes Claude's shell commands on macOS, Linux, and WSL2, and a command that needs a host outside the list fails. This field isn't the cause if the list contains `*`, or consists only of **Package managers** and **Public web pages (web fetch)**, because such lists do nothing in the terminal.

**A script using `claude -p` has a tool call refused.** Look for an entry set to `ask` in **Built-in tool policy** on **Capabilities**. Such an entry makes Claude Code ask before each matching call. In a script no one can reply, and Claude Code refuses the call.

**MCP servers that a developer or project configured are ignored.** This happens whenever **Allowed plugin MCP servers** on the **Connectors** page is filled in.

**Local servers are missing from `/mcp`.** The likely cause is that **Allow local MCP servers** on **Connectors** is off. Claude Code 2.1.335 or later then doesn't start local (stdio) MCP servers added by developers, projects, or plugins. A hook that checks tool calls through one of those servers stops checking them as well.

**A `localhost` MCP server still works with that switch off.** That is expected. **Allow local MCP servers** doesn't cover servers at a URL, and a `localhost` address counts as a URL.